**Zoho Sign in the Claude marketplace: an overview**

Zoho Sign appears in the Claude marketplace as a connector that can be added to Claude. The listing calls the underlying component the Zoho Sign MCP Server and says that it lets AI assistants manage electronic signatures and document signing workflows using natural language. In practice, this means that a person describes a signing task in ordinary words and the assistant carries it out through the connector.

The listing names three kinds of objects that the connector works with: signature requests, documents and templates. For these it gives four actions, which are to create, send, track and manage them. A request to an assistant might therefore concern preparing a new signature request, sending it out, or following its progress afterwards.

Two further abilities come with a condition. According to the listing, the Zoho Sign MCP connector can automate signing workflows and monitor document status, but only when it has the required permissions. The listing attaches that condition to those two abilities specifically.

An assistant reaches a connector's functions through tools, which are the named operations that the connector exposes. The Zoho Sign connector lists four of them: `ZohoMCP_executeTool`, `ZohoMCP_getFeatures`, `ZohoMCP_getSchema` and `ZohoMCP_listTools`. All four names share the prefix `ZohoMCP_`, and none is named after signature requests, documents or templates.